**Should `lapsed` page someone for a configuration change?**

*I'm about to title an alert "Security setting modified" and fire it on every `lapsed` activity. Reasonable?*

That title claims more than the event shows. In the Compliance API's Activity Feed, a Security posture attestation activity with `action` `lapsed` means that the check result, or the control's current value, differs from the one the attestation was saved against. The attestation ended automatically as a result.

A setting may not have changed at all. The current value can differ for other reasons, for example when Anthropic rewords it. Something like "Attestation ended: control no longer matches what was attested" is accurate, and the Security posture results endpoint gives the control's current result.